Marta runs a small online shop that sells ceramic tableware, and she spends her evenings answering the same questions about shipping and care instructions. Most of the answers are already written on her website. She wants an automated helper that draws on those pages, and she wants to see how it handles a genuine question before she relies on it.

Quickchat AI, a plugin listed in the Claude marketplace, covers both steps. Its listing says that a user can build a customer support AI Agent from their website and then try it with a real customer question. For Marta, that means building the AI Agent from her shop's site and then giving it a question that a buyer actually sent, such as whether a glazed bowl is safe in the dishwasher. The listing places this trial before putting the AI Agent live.